**Responding to a compliance review case from Rust (beta)**

Answering a compliance review case with the Anthropic Rust SDK means a `POST` to `/v1/compliance/review/cases/{case_id}/respond`. The method that makes this request is `respond(CaseRespondParams)`, and its awaited result is a `BetaComplianceReviewCase`. Looking cases up takes one of two `GET` calls. `list(CaseListParams)` queries `/v1/compliance/review/cases` and comes back as `Page<BetaComplianceReviewCase>`, and `retrieve(CaseRetrieveParams)` queries `/v1/compliance/review/cases/{case_id}` and comes back as a single `BetaComplianceReviewCase`. All three live on the beta accessor `client.beta().compliance().review().cases()`.

```text
client.beta().compliance().review().cases().respond(CaseRespondParams)
    -> BetaComplianceReviewCase
```